**Image count cap and accepted file types on Claude Platform**

The image count cap is 600 for each Claude API request, or 100 when the model has a 200k-token context window. On claude.ai it is 20 per turn. Once an API request exceeds 20 images, a lower per-image dimension limit applies to all of its images. Accepted file types are JPEG, PNG, GIF, and WebP. Size limits exist for each image and for the whole request, and the request limit can be reached before the count cap.